Amara reviews code in the mornings. She wonders whether an agent that proposed a clean fix overnight could add more commits to the branch after its proposal passed the automated checks.

The Sentry autofix quickstart (`managed-agents/sentry-autofix` in anthropics/claude-quickstarts) handles this in two steps. First, once the pull request is open, the host server replaces the repository token of the Managed Agents session, so the session can't push again.

Second, as a backstop, the host inspects the branch once more when the session ends. It closes the pull request in two cases: if later commits would not pass its checks, or if the branch can't be read. Those checks refuse a branch whose commit messages would close another issue and a branch that changes anything under `.github/`.